Students who need math tutoring and teachers who need support are the two audiences for a pair of mobile tools built with Claude for Sub-Saharan Africa. The student tool is a virtual math tutor named Rori, and the teacher tool is a support system named Tari. Their role is to add learning resources alongside the educational systems already in place, not to take over from them. The developer of both is Rising Academies, an education organization featured in an Anthropic customer case study for the Claude Platform.